An unfinished npm install and a server that has not yet started are the two usual reasons the Minecraft bot fails during Agent Battle setup. The first appears as `Cannot find module`; the second appears as `ECONNREFUSED` and calls for a 10-second wait before running setup again. The `/cwc-setup` Claude Code command in anthropics/cwc-workshops directs Claude to look for these messages in the bot's log file, `/tmp/mc-bot.log`.